The Compliance API is enabled by a different role in each type of organization:

- **Claude Enterprise:** the primary owner, for every linked organization at once.
- **Centralized Management:** a parent organization owner.
- **Eligible standalone Claude Console organization** (no parent organization): an organization admin.

Other organizations, including those with Enterprise Frontier Safeguards, fall outside these three cases and are covered by the Compliance API setup instructions.